# Doing the arithmetic: `exp` minus `iat` for two Azure workloads in one tenant

A team calls the Claude API through Workload Identity Federation from two places: a pod on Azure Kubernetes Service (AKS) using Entra Workload Identity, and a Container Apps service using a managed identity. Both present Microsoft Entra tokens to one Anthropic federation issuer, created by the **Connect workload** wizard with `max_jwt_lifetime_seconds` at `7500`. The pod succeeds. The Container Apps service receives a `401` `authentication_error` that says only `Authentication failed`.

The deny reason for such a response is in the Claude Console at `https://platform.claude.com/keys/workload-identity?tab=history`. The next move is to decode the token and rule out the usual Azure-side causes: issuer, lifetime, audience and claim names.

For the pod, the token to decode is the Entra token from the `client_credentials` exchange, fetched inside a labeled pod, since the federation rule does not evaluate the projected Kubernetes file. The two tokens share a shape: `iss` is `https://login.microsoftonline.com/<TENANT_ID>/v2.0`, `sub` and `oid` are the identity's object ID, `aud` is `<APP_ID>`, `tid` is `<TENANT_ID>`, `azp` is the identity's client ID (`AZURE_CLIENT_ID` in the pod), and `ver` is `2.0`. The lifetimes differ:

| Token | Span from `iat` to `exp` | Fits in 7,500 seconds? |
|---|---|---|
| AKS `client_credentials` | Random 60 to 90 minutes by default (3,600 to 5,400 seconds) | Yes |
| Managed identity | Up to 24 hours (86,400 seconds) | No |

The issuer's 1-hour default would reject the managed identity token as well. Editing the issuer on the **Issuers** tab and raising `max_jwt_lifetime_seconds` to `86400` covers both workloads. The longer limit also keeps a leaked Entra token exchangeable for longer, and the response to a leak is to disable the federation rule.